**Q: Roughly how big is the Zoom Contact Center API? I'm trying to scope a client library.**

A: The endpoint inventory in the Zoom plugin for Claude, which mirrors Zoom's official API Hub OpenAPI document for Contact Center, reports 278 endpoint operations across 157 path templates, grouped under 25 tags. A tag is a named group of related operations, such as Queues, Users or Asset Library. Operations outnumber paths because one path template can accept several HTTP methods. The template below, for example, accounts for three operations:

```
GET    /contact_center/address_books/{addressBookId}
PATCH  /contact_center/address_books/{addressBookId}
DELETE /contact_center/address_books/{addressBookId}
```